CI/CD Integration, one of the four core skills in the NightVision plugin on the Claude plugin marketplace, generates pipeline configurations. It supports GitHub Actions, GitLab CI, Azure DevOps, Jenkins, BitBucket and JFrog. A user can invoke it directly with `/ci-cd-integration`. NightVision is a DAST (Dynamic Application Security Testing) and API Discovery platform for web applications and REST APIs.